An architecture firm uses a drafting assistant from a vendor that offers Claude to many clients. The firm hosts its own S3 bucket and wants the roles in its AWS account to serve only its own traffic.

In the Enterprise Frontier Safeguards (EFS) bucket Terraform file, `user_profile_id` does this. It defaults to empty; otherwise it starts with `uprof_`, and the vendor has the value. Set, the IAM roles accept only the calls Anthropic makes for that customer. Empty, they accept calls for the whole organization named by `organization_id`, which can include the vendor's other customers.

```bash
AWS_REGION=us-east-1 terraform apply -var "bucket_name=<bucket name>" \
  -var "organization_id=<organization id>" -var "region=us-east-1" \
  -var "user_profile_id=<your user profile ID>"
```

The firm passes it on every apply, unless its copy has the value written in. A vendor applying the file for one of its customers passes that customer's ID the same way.